**Inspecting one tool call without reading the whole turn**

*Do I have to dig through a turn's full message list to see a single tool call in Claude Managed Agents, or is there a shortcut?*

Go straight to the tool span, the OpenTelemetry span for that one tool use. With the Full content mode on, it carries both halves of the call:

```text
gen_ai.tool.call.arguments      the arguments
anthropic.tool_result.content   the result
```

Note that the prefixes differ: `gen_ai.` for the arguments and `anthropic.` for the result. Reading this content requires Full content, and Metadata only is the default mode. When content goes over the span's limit, 0.75 MB by default, a tool span drops blocks from the end of the result and `anthropic.content.truncated` is set to `true`.